**What to do after an MCP tunnel change has rolled out**

New pods that are Ready on Kubernetes, or passing log checks on Docker Compose, still leave one task for an operator who changed a Claude Enterprise MCP tunnel. Unless the change was deployed as part of a different procedure's steps, such as an upgrade to a new release, the remaining task is to test the tunnel with a tool call.